**Why `opus` may point to a different model after an upgrade**

After installing a newer Claude Code release, a developer may find that a fresh session opens on a different model than before, or that `opus` or `sonnet` now resolves to another model. Nothing fails when this happens, and an unchanged LLM gateway configuration doesn't rule it out. Each version of Claude Code carries its own choice of starting model and its own resolution for aliases. Administrators planning upgrades track this area as the default model and aliases.